Commit or pull request rules written in CLAUDE.md may go unfollowed because they compete with guidance that Claude Code supplies by itself. There are two ways to address the clash, both through settings. To switch off the built-in rules for commits and pull requests, use `includeGitInstructions`. If what you need is different attribution text, the setting to change is `attribution`.